**Q: The Google Cloud call for editing a Claude telemetry destination uses a Bearer header just like api.anthropic.com does. So that's my `ANTHROPIC_API_KEY` in there, right?**

No. The header has the same form, but it carries a different credential. On Google Cloud (Anthropic managed), the beta Update a Telemetry Destination request authenticates with a Google access token from Application Default Credentials instead of an Anthropic API key. The `gcloud` command-line tool prints that token, and the shell inserts it into the header:

```bash
-H "Authorization: Bearer $(gcloud auth application-default print-access-token)"
```

Note the `application-default` part of the command. The form `Authorization: Bearer $ANTHROPIC_API_KEY` belongs to the direct Claude API at `api.anthropic.com`. For requests to `claude.googleapis.com` that change a destination (the OTLP/HTTP endpoint receiving your OpenTelemetry spans), use the `gcloud` token shown above.